Fatima, a junior analyst, is reviewing when her team's agents run. One schedule ends in 0 and another ends in 7, and she suspects that one of them is a typo or that they fall on different days.

Neither is a mistake. In the Anthropic Terraform provider's `anthropic_beta_deployments` data source, which lists Claude Managed Agents deployments, `items.schedule.cron.expression` is a 5-field POSIX cron expression. The fields come in this order:

```
minute hour day-of-month month day-of-week
```

For example, "0 9 * * 1-5" means weekdays at 9am: minute 0, hour 9, and days 1 through 5 of the week. Day-of-week runs from 0 to 7, and 0 and 7 both mean Sunday. The two schedules Fatima flagged therefore name the same day of the week, and she only has to compare their other four fields.